**Bundle rules and limits decide plugin eligibility**

The Claude Tag Bundle rules and limits say which plugins can be added to a Bundle, and they also set out entry rules and limits. A Bundle gives Claude tools in the Slack channels and workspaces it's attached to and can load plugins into Claude's sessions, but only some plugins qualify. The Claude Tag API refuses to add one that doesn't meet the conditions for adding plugins. This API is a beta, and access is confined to Claude Enterprise organizations.